Reviewing rendered manifests is the last thing to do before installing Claude Platform MCP tunnels (research preview) on Kubernetes with programmatic access. Three steps come earlier. The cluster's OIDC issuer gets registered and a Workload Identity Federation rule created; the defaults of chart version 2.1.0 get written to `values.yaml` with `helm show values`; and the tunnel attachment and routes get filled in. The review itself follows whatever vetting practices your organization uses, and the output to inspect comes from `helm template`:

```bash
helm template mcp-tunnel \
  oci://us-docker.pkg.dev/anthropic-public-registry/charts/mcp-tunnel \
  --version 2.1.0 \
  -n mcp-tunnel \
  -f values.yaml > rendered.yaml
```